**Which region has a model, and when does it retire?**

Before choosing a region for Claude Models on Google Cloud (Google managed), a developer may need two answers: whether that region offers the Claude model they want, and when the model retires. Because Google runs this offering within Google Cloud's Agent Platform, the place to look is Google Cloud's own documentation. Both the per-region model offerings and the retirement dates appear at https://docs.cloud.google.com/gemini-enterprise-agent-platform/models/partner-models/claude, a page named "Anthropic Claude models on Agent Platform".